When Ingrid opens `/model` in Claude Code's fullscreen rendering, she likes to reread the last few messages before choosing, and a faded conversation behind the dialog is hard to read on her monitor.

The environment variable `CLAUDE_CODE_DIM_BEHIND_DIALOGS` controls this. With `0`, the conversation stays at full brightness behind command dialogs such as `/model`. With `1`, the conversation is dimmed, except when `CLAUDE_CODE_ACCESSIBILITY` is `1`.

Ingrid adds it to `~/.claude/settings.json` so it applies every time `claude` runs:

```json
{
  "env": {
    "CLAUDE_CODE_DIM_BEHIND_DIALOGS": "0"
  }
}
```

She needs Claude Code v2.1.346 or later for the variable to work.